The Rystad Energy - Ask Data connector, which links Claude to Rystad Energy's data cubes (its proprietary datasets such as UCube and PowerCube), is read-only. It runs queries against the data that the user subscribes to, and it never changes anything in the user's Rystad account. Its activity is limited to finding cubes and retrieving figures from them.